**Q: I keep going back and forth on whether a rule should live in the prompt or in a tool description, and I'm also unsure my requests are being cached. Does commerce-builder cover either of these?**

Both, in two separate skills of the commerce-builder Claude Code plugin from Anthropic's anthropics/commerce-agents repository. The `commerce-architecture` skill holds rules for which layer a rule belongs in (tool description, prompt, or skill), along with one model per conversation and the backend interface. Your caching question falls under `commerce-prompt-caching`, which covers keeping the static prompt and tool list byte-stable and checking that requests hit the cache.